Elena blocked a plugin tool for the sales operations group in Claude Desktop 3P, but an analyst who is also in the finance group keeps using it. The analyst gets plugin sources from both groups.

The relevant rule in the Enterprise Admin Console covers **Organization plugin settings**, which are tool permissions. Normally they come from the highest-ranked permission policy that sets them, or else from the organization-wide settings. When a user gets marketplaces from several policies, the permissions in all of that user's policies apply instead.

There is one catch. If several policies set permissions for the same server, only the highest-ranked policy's permissions apply to that server, and a lower-ranked policy's block on one of its tools does nothing. Finance ranks higher and sets permissions for this server, so Elena needs to add the block to the finance policy or drag sales operations above it.